An aquarium's Python service condenses keepers' feeding logs with Claude. So far its author has pasted Okta tokens in by hand for testing, and he needs code that gets one on demand.

Workload Identity Federation (WIF) exchanges an Okta JWT for an Anthropic access token, and the Anthropic Python SDK obtains that JWT from a token provider: a function with no arguments that returns a `str`.

```python
import os
import httpx2


def fetch_okta_token() -> str:
    response = httpx2.post(
        f"{os.environ['OKTA_ISSUER']}/v1/token",
        data={
            "grant_type": "client_credentials",
            "scope": "anthropic.access",
            "client_assertion_type": "urn:ietf:params:oauth:client-assertion-type:jwt-bearer",
            "client_assertion": build_signed_client_assertion(),
        },
    )
    response.raise_for_status()
    return response.json()["access_token"]
```

`build_signed_client_assertion()` is his own helper, producing an RFC 7523 JWT signed with the Okta app's private key. The scope must be one granted on the custom authorization server, because Okta rejects `client_credentials` requests that lack a granted scope. The function then goes to `identity_token_provider` on `WorkloadIdentityCredentials`.